Change detection in `ant apply` (`ant` CLI 1.30.0 or later) rests on fields stored in its lockfile, `claude-lock.json`. The `hash` fingerprints what the command last sent to the Claude API, which lets a later run notice an edited file. Edits made outside the files are caught differently, by resource kind. For an agent or a skill, the recorded version is compared with the current one. For any other resource, such as a deployment or a memory store, the comparison uses the `updated_at` timestamp recorded in `stamp`.